Ahmed's team reaches Claude through Claude Models on Google Cloud (Anthropic managed), and he wants quicker responses while iterating on a data pipeline in the terminal. He asks a colleague whether any speed option exists on that platform.

It does as of Claude Code 2.1.352, which added fast mode on Claude Models on Google Cloud (Anthropic managed). He turns it on with:

```
/fast
```

Three conditions come with it. That release offered fast mode there for Opus 5.5 and the newest Fable. It excluded Claude Desktop, so a teammate working in that app would not get it. And if fast mode is refused, Claude Code falls back to standard speed, which means Ahmed's work continues at the normal pace instead.